An engineer at a company on the Team plan wants more usage credits and has no access to billing. From her phone she runs `/usage-credits` in the session connected to her work laptop, then waits for her admin to respond. The admin never receives anything.

She is connected through Remote Control, which drives a local Claude Code session from the Claude mobile app or claude.ai/code. The `/usage-credits` command works from mobile and web, with an exception for Team and Enterprise members without billing access: for them it doesn't send a usage-credits request to the admin. Sending needs a confirmation that appears only in the interactive CLI, and the command tells her to run it there instead.

To get the request to her admin, she runs the command in the interactive CLI and confirms:

```text
/usage-credits
```